**A conversation about who controls the key**

Priya administers her company's Claude Enterprise account. Tomas runs its cloud infrastructure, which is split between Azure and AWS. They met to talk through customer-managed encryption keys (CMEK).

**Tomas:** Start with the mechanics. Where does the key come from?

**Priya:** From you. You create it in our own key service, and Anthropic uses it to encrypt certain data at rest that Claude stores.

**Tomas:** Most of our keys sit in Azure Key Vault, and a few are in AWS KMS. Does either work?

**Priya:** Both can hold the key for Claude Enterprise. They're both options for Claude Platform too, if the developers set up CMEK there.

**Tomas:** And once Anthropic is using it, what can I still do?

**Priya:** It stays under our control. You can rotate it, you can audit its use, and you can remove Anthropic's access.

**Tomas:** Suppose I disable it. Is Anthropic locked out that second?

**Priya:** Don't plan on an instant effect. The expectation is that within about an hour of the key being disabled, Anthropic can no longer decrypt the data it protects.

**Tomas:** What about deleting it?

**Priya:** That's the action to guard most closely. If the key is deleted, Anthropic can't recover the protected data, and it doesn't matter whether the deletion was deliberate.

**Tomas:** Then I'll decide who on my team is allowed to disable or delete this key before I create it.